An engineering manager, Daniel, needs to block out calendar time for bringing Claude into his team's incident rotation and wants to know what each step will change. The `oncall-setup` skill in Anthropic's oncall-kit tells Claude to open every phase, Phase 0 included, with a four-line briefing as the first text of its reply, before any tool call. The briefing says what happens, how long it takes, what changes, and what the gate (the closing question for the human) will ask. Claude then runs the phase, delivers its output and stops at the gate.

For Daniel's calendar, the skill estimates Discover at ~10 min, Mine at ~30–60 min of Claude's work plus ~20 min of human review, Interview at ~15 min of questions, Validate at ~30 min, and Install at ~15 min of the human pasting routines.